# How to create a compact CLAUDE.md for Claude Code

CLAUDE.md is the Markdown memory file that Claude Code reads at the start of each session in a project. These steps produce a short one that holds what the project needs and nothing more.

**1. Work without the file first.** Claude Academy's Claude Code 101 course recommends starting a project with no CLAUDE.md at all. Doing so shows you where you constantly have to course-correct Claude Code. Knowing those points keeps the eventual file compact and focused on only the necessary information.

**2. Generate a draft.** When you are ready, run this command in Claude Code, and Claude writes a CLAUDE.md for the project:

```
/init
```

**3. Trim the draft.** Read what Claude wrote. For each line, ask whether you would bother telling it to a new teammate, and cut the line if you would not.

**4. Add one recurring correction.** Pick something you keep repeating to Claude and put it in the file.

**5. Test the correction.** Start a new session, ask for something that the correction covers and check whether Claude follows it.

**6. Keep saving rules as they come up.** If you later catch yourself correcting Claude on the same point again and again, ask it explicitly to save that rule to memory. For instance:

```
Always use server actions instead of API routes. Save that rule to memory.
```

Claude records the rule in CLAUDE.md and knows it the next time you open the project.